After fireworks appeared behind her chat on cue, Priya, a coding instructor preparing a lesson on plugins, became curious about how much of the conversation a background-scene plugin has to read to manage that.

The README of Anthropic's Theme examples plugin answers this. According to it, the plugin looks at what Claude says for one word, "merged", which sets off the fireworks show, and keeps none of it. At the start of each turn it checks the chosen theme and reads no text of the user's prompt.

To tell sessions apart, the README says, it reads one environment variable, the desktop app's id for the session, and nothing else from the environment. It also states, "It sends nothing anywhere." Since the plugin is meant to be read, Priya can take her class through its files under `plugins/theme-examples` in the `claude-plugins-official` repository.